# Annotated listing: 256-dimension code vectors from `voyage-code-4`

This Python listing uses the `voyageai` package (version 0.3.7 or later for a MongoDB Atlas model API key, read from `VOYAGE_API_KEY`) to create Voyage AI embeddings, which are numeric vectors representing text, and then shorten them.

```python
import voyageai
import numpy as np


def embd_normalize(v: np.ndarray) -> np.ndarray:
    row_norms = np.linalg.norm(v, axis=1, keepdims=True)
    if np.any(row_norms == 0):
        raise ValueError("Cannot normalize rows with a norm of zero.")
    return v / row_norms


vo = voyageai.Client()
embd = vo.embed(["Sample text 1", "Sample text 2"], model="voyage-code-4").embeddings
short_dim = 256
resized_embd = embd_normalize(np.array(embd)[:, :short_dim]).tolist()
```

**`model="voyage-code-4"`.** This is Voyage AI's model for code retrieval and agentic coding. Other content has its own specialist: `voyage-law-2` for legal tasks, `voyage-finance-2` for finance, `voyage-context-4` for chunk-level and document-level retrieval, and `voyage-multimodal-3.5` for text, images and video.

**`.embeddings`.** By default, `voyage-code-4` returns 1024 floating-point numbers per text. A retrieval application would also pass `input_type` as `"query"` or `"document"`.

**`[:, :short_dim]`.** The slice keeps every row and the first 256 columns. It is valid because Voyage AI models offering multiple output dimensions, this one included, generate Matryoshka embeddings: one vector containing coarse-to-fine representations. The dimensions to retain are the leading ones.

**`embd_normalize`.** After truncation the vectors must be normalized again. The helper divides each row by its Euclidean norm to make a unit vector. If any row has a norm of zero, it raises `ValueError` rather than dividing by zero.

**`.tolist()`.** The NumPy array becomes ordinary Python lists.